# Troubleshooting file uploads in Claude

**Symptom: a PDF is rejected with "Uploaded file is too large."**
Check the page count. Claude doesn't accept PDFs of more than 1000 pages, and an attempt to upload one produces this error. Consider dividing the document into smaller sections so that each part stays within the limits, then upload the parts. The same advice holds for larger files in general.

**Symptom: an XLSX spreadsheet won't upload.**
XLSX is the one supported document type with a prerequisite. Code execution and file creation must be enabled in your account before Claude accepts XLSX files. Turn it on and try again.

**Symptom: you aren't sure whether a document's format is the cause.**
Compare the file with the document types that Claude works with:

- PDF
- DOCX, ODT, RTF
- TXT, HTML, EPUB
- CSV, JSON
- XLSX, with code execution and file creation enabled

**Symptom: a DOCX file uploads, but Claude can't discuss the pictures in it.**
Nothing went wrong with the upload. Claude takes only the text from non-PDF documents, so photos, diagrams and other images embedded in such files can't be read or interpreted. This applies to an EPUB, HTML, ODT or RTF file just as it does to DOCX. If a picture matters, save it separately in a supported image format, such as PNG or JPEG, and attach it to the chat as an image.